A customer-managed encryption key (CMEK) added to a Claude Enterprise organization before December 10, 2026 comes with a search caveat. Content added between key setup and December 10, 2026 might be missing from search until it is next updated. The condition is the date on which the key was added: this particular window concerns only organizations that added theirs before that date.